A developer at a publishing house has been asked for two jobs: a nightly report on how Claude is configured in Slack, and a script that edits those settings. He wants to request the right access once.

Both jobs use the Claude Tag API, a beta for Claude Enterprise organizations that manages Claude Tag (Claude as a teammate in Slack). Two prerequisites must be in place. First, Claude Tag has to be set up with at least one Slack workspace or Enterprise Grid. Second, he needs an Enterprise Admin API key, which the organization's primary owner creates.

Scopes determine what the key allows. The `read:claude_tag` scope is required, and `write:claude_tag` is added to make changes. The nightly report only reads, so `read:claude_tag` covers it. For the editing script, he asks the primary owner for a key with both `read:claude_tag` and `write:claude_tag`.